# Decision guide: GitHub Issue or `seps/` file for an MCP proposal?

This guide reflects SEP-1850, the Model Context Protocol process proposal created on 2025-11-20 that defines how SEPs (MCP's written proposals) are authored and reviewed. Its status is Final, and it records the design as accepted, without later changes.

**You have an early idea and want reactions.** An issue is allowed for this and is entirely optional. Add a link from the issue to the SEP file as soon as a pull request exists.

**You are writing the proposal itself.** Use a markdown file in `seps/`. That text is the authoritative one, whatever an issue says.

**You opened an issue first and need a SEP number.** Ignore the issue's number. SEP numbers derive from pull request numbers, a rule that avoids numbering races and conflicts, ties each proposal to its discussion and keeps review in one thread.

**Your SEP already exists as an issue from the earlier process.** Nothing needs to change. Issue-based SEPs stay valid without migration, and historical links to those issues continue to work.

**You are citing proposals in a new SEP.** Future SEPs should reference the file locations in `seps/`.

**You are a maintainer tidying the archive.** Backfilling historical SEPs into `seps/` is permitted for archival purposes, but it is not required.

Issues and files are not equal alternatives, because two canonical processes risked drifting apart and confused contributors. With files as the primary method, new contributors carry less overhead, the SEP corpus stays consistent and sponsors have less to maintain.